A passenger might tell Claude that they are travelling today or tomorrow on an Indian Railways train, or might ask where their train is. The RailCore plugin includes a skill intended for these situations, which starts from the passenger's PNR and gives help for the day of the journey. Its name is `travel-day`.